Aisha's chatbot searches equipment manuals that were split into small pieces. One piece reads only "Tighten to the value above and repeat for the second unit." Searches for the relevant pump never surface it, because the piece names neither the pump nor the procedure.

This is a known weakness of basic retrieval-augmented generation (RAG): individual chunks often lack sufficient context when they are embedded in isolation. Contextual Embeddings, a technique described in the Claude Cookbook guide "Enhancing RAG with contextual retrieval" (September 13, 2024), target this problem. Claude is used to generate a brief description that "situates" each chunk within the document it came from. The chunk is then embedded together with that description, which creates a richer vector representation than the bare text.

For Aisha, the tightening step would be embedded alongside a short note about where it belongs in the manual, giving the search more to match against.